**Q: My teammate entered an API credential for Claude Tag through a setup link yesterday. I thought that made it live right away, but Claude still can't use it. What's left to do?**

A credential submitted through a setup link needs an admin's approval. In Claude Tag, it waits with the status **Approval needed** on the **Requests** tab of **Notifications** or **Home** in admin settings. Open that tab, click **Review**, and then click **Approve**. To confirm that the custom connector works afterward, start a new thread in a channel where it applies, ask Claude for a small read against the API, and check the service's audit log for the call.